**What gaps should I watch for in the Washington and Arizona Medicaid billing documents?**

The state Medicaid policy checklist in the fraud-detection skill of Anthropic's anthropics/healthcare repository flags a few. Washington's HCA lists its Apple Health billing guides on a single accordion index of 176 dated PDFs, named in the pattern `*-bg-*.pdf`. The checklist notes that NEMT (non-emergency medical transportation) is brokered in Washington, and that HCBS (home- and community-based services) and personal care fall under DSHS rather than HCA. Arizona's AHCCCS FFS Provider Billing Manual comes as 29 per-chapter PDFs and has no standalone lab chapter. The checklist names the AMPM as that manual's coverage-policy companion. Both states' documents can be fetched with curl and need no login.